**Q: Could someone show a full Claude Managed Agents create call with dynamic workflows? I use Python, and my teammate uses TypeScript.**

This Python SDK example creates a contract reviewer on `claude-opus-5-6`. The `multiagent` block enables workflow runs (background programs that run many agents), and the `system` prompt says when to start one. Web fetch and search are disabled.

```python
agent = client.beta.agents.create(
    name="Contract Reviewer",
    model="claude-opus-5-6",
    system="You review contracts. When you're asked to review more than a few contracts, start a workflow run that reads them in parallel and combines the findings. Review one or two contracts yourself, without a run.",
    tools=[{"type": "agent_toolset_20260401",
            "default_config": {"permission_policy": {"type": "auto"}},
            "configs": [{"name": n, "enabled": False} for n in ("web_fetch", "web_search")]}],
    multiagent={"type": "multiagent_20261001", "workflows": {"type": "enabled"}},
)
```

TypeScript calls `await client.beta.agents.create({...})` with the same fields, including `multiagent: { type: "multiagent_20261001", workflows: { type: "enabled" } }`. Managed Agents is in beta, and Amazon Bedrock doesn't accept this type.